Yuki has just taught her documentation server to offer Claude packaged writing instructions. So far she has only poked at it with hand-written HTTP requests, and she wants to see how a real client treats it.

Claude Code works as a test client for skills served with the MCP Skills extension. Skills from a server added directly require Claude Code v2.1.331 or later. In her terminal, she runs two commands, replacing the URL with her server's own:

```bash
claude mcp add --transport http docs https://mcp.example.com/mcp
claude --debug=mcp
```

The first command adds the server over HTTP under the name `docs`. The second starts Claude Code with MCP debugging, and the debug log names any skill entries that were dropped. For a server added this way, Claude Code skips the 32 KiB frontmatter limit and the limits on scanned skills, so Yuki checks those separately.